**Q: Two things I'm wondering before I turn on speed-to-lead. Do all leads get the same size of answer, and what if my office manager already wrote back to someone?**

A: The speed-to-lead skill in Anthropic's Small Business plugin has a rule for each. On size, it tells Claude to match the prospect's register, meaning the length and detail of what they sent. A three-word inquiry gets a short reply and a detailed one gets a fuller answer, with every reply still under 100 words.

On your office manager, the rule reads "Never reply under a human's response." Claude is told to check the thread first, so an inquiry that a person has already answered should not get another reply from the skill below that answer.